A postdoc has two models of the same binder–target complex, her design and an independent re-prediction. She wants a single number that says whether the binder sits in the same place in both.

DockQ (Basu & Wallner, PLoS One 2016; also DockQ v2) measures pose agreement between two models of the same complex. The thresholds reference of Anthropic's binder-gauntlet skill lists it among the conventions for complex re-prediction and gives its CAPRI quality classes:

| DockQ | Class |
|---|---|
| ≥ 0.80 | high |
| ≥ 0.49 | medium |
| ≥ 0.23 | acceptable |

Her pair scores 0.55, which falls in the medium class. A score of 0.30 would be acceptable, and 0.15 would reach none of the three. The reference asks that the publication be quoted when a threshold is applied, so she cites Basu & Wallner beside the value.